**"Not eligible yet" is on our EFS page with no date anywhere. Dead end?**

Click **Contact support**. That's the step to take when the page doesn't say when you can apply again for Enterprise Frontier Safeguards (EFS, in beta).

As a decision status in Anthropic's Verification Portal, **Not eligible yet** has two possible meanings: Anthropic didn't approve the application, or an earlier approval has ended. The label is the same in both cases, and so is the rule for what to do next. When the page does tell you when you can reapply, wait until that time and then click **Apply again**. When it doesn't, as in your case, support is the route.